Clearer, warmer writing and a 1M context window at standard API pricing, without a long-context premium, describe the strongest Opus 4 model on the Claude API: Claude Opus 4.8, ID `claude-opus-4-8`. A project on Claude Opus 4.7 meets no new breaking changes on the way there; it changes the model ID and re-tunes its prompts. Opus 4.7 and Claude Opus 4.6 also have 1M context. A project that remains on Opus 4.6 is advised to use adaptive thinking and must stream large outputs, up to the 128K max.